The External Researcher Access Program is the route Anthropic named for researchers who want ongoing access to Claude Opus 4.1. That model was announced as retired on Aug 5, 2026, and requests to `claude-opus-4-1-20250805` on the Claude API now return an error. Researchers can request continued access to it through this program.